Provisioning a tunnel and registering the organization's CA (certificate authority) certificate are setup tasks in MCP Tunnels (private beta), and both rely on one credential. Once they are done, the running MCP Gateway has no use for that credential, and the right step is to revoke it. The credential is the Anthropic API token for the Tunnels API, created by going to claude.ai → Organization Settings → Connectors → Tunnels API.